An assistant turn might contain a fenced HTML block and also attach the same page as a saved file:

```json
{"role":"assistant","content":"...","attachments":[{"kind":"html","ref":"v2/out/case_3.html"}]}
```

In the claude-api skill's full hill-climbing eval viewer, the attached file renders below the turn and the fenced block in `content` shows only as source code, with its inline-render toggle withheld. The presence of `attachments` on the turn triggers this for every fenced block in that turn's text. A reviewer of the Claude app's output thus gets one rendering of it, under the rule called one slot per artifact.